**My requests with the browser toolset go through without errors. That means browser use is covered for HIPAA, doesn't it?**

No. Claude's browser use tool (`browser_toolset_20260801`, which lets Claude act on webpages in a browser your application runs) is not HIPAA eligible, and HIPAA readiness does not cover it. Requests that include the tool are simply not blocked, so a normal response tells you nothing about coverage, and no block will alert you to the gap.

Keep this separate from zero data retention, where the answer differs. The browser use tool is eligible for zero data retention, subject to restrictions on Covered Models, and that eligibility leaves its HIPAA status unchanged.